`extraKnownMarketplaces` constrains how a Claude Code plugin seed (a plugins directory populated at build time) is built. When user or managed settings declare a seed marketplace's name under that key, build the seed from the declared source and `ref`. Policy still applies too: the managed `strictKnownMarketplaces` allowlist and `blockedMarketplaces` blocklist check the source recorded for a seed marketplace, so administrators need to allow the source the seed came from.